**Our sessions all carry a `project_code` metadata key, yet the callback that signs gateway assertions for self-hosted Claude Managed Agents never sees it. Why?**

Nothing is forwarded until you ask for it. `inference.credentials.assertion.forward_metadata` (`CMA_INFERENCE__CREDENTIALS__ASSERTION__FORWARD_METADATA`) names the session metadata keys whose values the server sends to the assertion callback, and it has no default. Add `project_code` there, and the value arrives under `session.metadata` in the request body. The setting applies only with `inference.credentials.supplier: oauth_exchange`.

Treat what arrives as a claim made by the API caller, since the values are whatever that caller wrote. Before your callback signs an assertion based on a project code, have it check that code against your own records.